**Q: How does `k12-lesson-plan-creation` decide which words make the vocabulary list in a science plan, and what does it do about student misconceptions?**

In Anthropic's `k12-lesson-plan-creation` skill, the Vocabulary section is a reference list of the terms the lesson introduces, with student-friendly definitions. A term belongs there because a phase teaches it, anchored to something concrete such as the diagram, an analogy or what students just observed. If a term shows up on a student page but no phase teaches it, the skill counts that as a gap in the lesson rather than in the list. The next section, "Anticipated student ideas & misconceptions," holds up to 3 entries. Each one follows the format *What students think* / *Why it persists* / *Teacher move*.